**Seven parameters in a SMART authorization redirect**

Seven query parameters go to the authorization endpoint when an app opened from an EHR asks for access: `response_type=code`, `client_id`, `redirect_uri`, `scope`, `state`, `aud` and `launch`. The `aud` value is the FHIR server URL. The app has `launch` because the EHR passed it, along with `iss`, in the initial redirect, and it knows the endpoint from fetching `/.well-known/smart-configuration` on the FHIR server. User authentication and authorization follow. These steps begin the SMART on FHIR EHR launch flow in `smart-auth.md` of Anthropic's Claude for Healthcare plugin.